**Destroying `anthropic_beta_agent` and `anthropic_beta_deployment`**

`anthropic_beta_agent` and `anthropic_beta_deployment` are Anthropic Terraform provider resources for Claude Managed Agents, and both call a beta API. Running `terraform destroy` on `anthropic_beta_agent` archives the agent permanently, and its deployments are archived with it. Move a deployment to a new agent first if you want to keep it. On `anthropic_beta_deployment`, `terraform destroy` archives the deployment permanently, which ends its schedule. Some resources in the provider have deletion protection, which is on by default; while it's on, destroy stops with an error instead.